"We turned on our own key last week, so the old alert receivers have moved over by now, right?" asks a developer at a chess-coaching app. They have not, and waiting longer won't change that.

Organization webhook endpoints (beta on the Claude API) live in the default workspace. When that workspace starts using a customer-managed encryption key, endpoints created before the key took effect are not re-encrypted automatically. Each of `name`, `description` and the signing secret stays under Anthropic's key until a request encrypts it, and no field shows which key protects a value.

Two Admin API requests per endpoint complete the move, each sent with the `anthropic-beta: webhooks-2026-10-07` header:

```
POST /v1/organizations/webhooks/{webhook_endpoint_id}
POST /v1/organizations/webhooks/{webhook_endpoint_id}/regenerate_signing_secret
```

The update handles `name` and `description`; the second request handles the secret. Install the new secret in the receiver immediately, because the old one stops working at once. The endpoint then depends on your key.